**Opting out of the reused search process on Windows (Claude Code)**

Reusing a single search process is how Claude Code 2.1.352 made searches quicker on Windows, on Bedrock, Vertex and Foundry as well. A user who does not want this can opt out by setting `USE_BUILTIN_RIPGREP=0`, with `rg` available on `PATH`. The tools that gained speed from the reused process are Grep and Glob.